**Are the tunnel certificate timestamps always populated?**

I typed `created_at`, `archived_at` and `expires_at` as required Unix integers in my model for the Claude Admin API's tunnel certificate. Safe?

**Answer:** No, on two counts. In the `BetaOrganizationTunnelCertificate` object, these fields are RFC 3339 datetime strings such as `2024-10-30T23:58:27.427722Z`, and two of them are nullable.

- `created_at` is a string giving the time the certificate was registered.
- `archived_at` gives the time it was archived, or `null` when it isn't archived.
- `expires_at` gives the time it expires, or `null` when it doesn't expire.

Model the last two as optional. The object is returned by `POST /v1/organizations/tunnels/{tunnel_id}/certificates`, a deprecated beta endpoint that `/v1/tunnels` on the Claude API supersedes and that will be removed after a migration window.